`allowed_hosts` and `path_prefixes` together set where a Claude Tag Bundle credential is sent. Both are lists of strings. `allowed_hosts` is required and names the hosts that get the credential. `path_prefixes` is optional and names the paths that get it; when it is omitted, the default is every path. In the Java and PHP SDKs the fields are `allowedHosts` and `pathPrefixes`, and in C# and Go they are `AllowedHosts` and `PathPrefixes`. The Claude Tag API is in beta, for Claude Enterprise organizations only.